**Anthropic PHP SDK 0.6.0: models and API features**

Version 0.6.0 of the Anthropic PHP SDK (`anthropic-sdk-php`) was released on 2026-02-19. It added two models, Claude Opus 4.6 and `claude-sonnet-4-6`. Its API features included adaptive thinking, speed mode and top-level cache control, also called automatic caching. Two further additions were a warning when thinking is enabled for certain models and a getenv helper that is aware of `$_ENV`.